# Timeline: from repeat questions to a weekly digest with Champion Kit

This sequence follows one way of using Champion Kit, a Claude Code plugin for Claude Code champions, starting from a terminal.

**Stage 1: trial.** With a local copy, `claude --plugin-dir ./champion-kit` tries the plugin without installing it.

**Stage 2: installation.** The plugin is listed in the `claude-plugins-official` marketplace:

```bash
claude plugin install champion-kit@claude-plugins-official
```

In a session, `/plugin install champion-kit@claude-plugins-official` or `/plugin > Discover` also works. The champion then starts a new session and types `/champion-kit:`.

**Stage 3: a command.** Two commands fall under "Bring people along". `/champion-kit:faq` turns repeat questions into an answer the team can find, while `/champion-kit:climb` works out which step a teammate, the champion or the team is on and what to try next.

**Stage 4: reading.** Both commands, like `maturity`, `patterns` and `hackathon`, hand their reading to the helper agent `repo-scout`. Lacking a shell and file-editing tools, it reads only the repository and approved files, such as a git history export or shared transcripts, and returns only counts, citations and words from fixed lists.

**Stage 5: confirmation.** One value in an unsafe form makes the command drop the whole report. Reported values are never run as commands, and the champion confirms each finding before it is used.

**Stage 6: scheduling.** `/champion-kit:routines` supplies ready-to-paste `/schedule` lines, including a weekly question digest. The others are a weekly patterns digest, a monthly stale guidance check, a quarterly maturity check and a monthly lead update draft. Scheduled tasks, which are in research preview, run unattended in the cloud, so every line limits its reporting, makes no edits and tells the session not to call connectors. The plugin's README advises keeping that wording and removing every connector possible when pasting.